**Claude Code Q&A: `--append-system-prompt`, `/doctor` and the auto-compact warning**

*`--append-system-prompt` is print mode only, correct?*

That stopped being true in Claude Code 1.0.51. Until then the flag was limited to runs using `--print` (short form `-p`). From that release on it could also be used in interactive mode.

Two other adjustments shipped in the same version. The `/doctor` command became able to help you identify invalid setting files and fix them. The threshold for the auto-compact warning also went up, from 60% to 80%. All three changes date from Claude Code 1.0.51.